**I administer our Claude organization. If plugins and connectors are merging for users, do my admin controls merge into one screen too?**

They're grouped together but remain mostly separate. In Organization settings, the Plugins & skills area and the Connectors area become one Plugins group, which has separate pages for plugins, connectors, policy, marketplaces, and requests. Most of your existing controls stay in place.

The unified Plugins change rolls out gradually to Team plans starting November 30, 2026, and to Enterprise plans in the following weeks. One control behaves differently from November 30 on both plans: if Skills are disabled for your organization, plugins are also blocked in the Claude Desktop app.